**The Fusion connector's 60-second device timeout**

The 60-second device timeout on the Fusion connector signals that a call was not delivered; it does not mean the call ran silently. That reading comes from the CAD adapter reference in the Claude for Manufacturing plugin, which lists it among behaviors observed on the live connector. The reference advises keeping each call under about 25 seconds, splitting long work across calls, and polling toolpath generation across calls.